**Reviewing a teammate's policy for Claude Platform on AWS. It lists two `sts:` actions that look unrelated to inference. Safe to strip them?**

Keep them. A principal needs three IAM actions to call the API on Claude Platform on AWS:

* `aws-external-anthropic:CreateInference` on your workspace
* `sts:GetWebIdentityToken`
* `sts:TagGetWebIdentityToken`

When the STS permissions are missing, you see a 403 `permission_error` that names `sts:GetWebIdentityToken` or `sts:TagGetWebIdentityToken`. The fix is to grant both actions, even if the message mentions only one, to the IAM principal that the error message names. Principals that authenticate with an API key also need `aws-external-anthropic:CallWithBearerToken`.